# Troubleshooting Claude Tag catch-up in Slack

**"I think I need to connect something before Claude can summarize this channel."**

You do not. Catch-up with Claude Tag, which means recaps and rollups of Slack threads and channels, runs on Slack history alone and needs no connections. Post the prompt in a channel that Claude is in.

**"I'm not sure what Claude can reach from here."**

Ask Claude directly in the channel:

```text
@Claude what can you access from this channel?
```

If a connection turns out to be missing, an admin can add it. That addition is not a prerequisite for recaps.

**"My morning rollup only retells yesterday's conversation."**

Look at the wording of the scheduling message. A request for a summary alone gives you a recap. Adding the words "waiting on someone" makes the rollup surface actions as well. The following message schedules a rollup for 9am on weekdays and includes that phrase:

```text
@Claude every weekday at 9am, post a summary of open threads in this channel and anything that looks like it's waiting on someone.
```

**"I got one summary and expected one each day."**

The prompt decides between a single summary and a recurring one. Include a schedule, as the message above does with "every weekday at 9am", to have the summary post each weekday morning.